To prepare a teacher for where students may struggle, a social studies plan names 2–3 anticipated challenges, each split into what students do, why it happens and the teacher move. Alongside them come specific prior knowledge assumed, 1–2 lesson goals in SWBAT ("students will be able to") form, and 4–6 grade-level vocabulary definitions, each brought in at the moment of need. The `k12-lesson-plan-creation` skill in anthropics/k12-teacher-skills sets these counts for a lesson that pursues just one of a unit's 3–5 supporting questions beneath its compelling question.